**`httpx2` and the reach of the 1.x transport change**

`httpx2` handles HTTP for version 1.x of `anthropic`, the Python SDK for the Claude API, taking over from `httpx`. It is a maintained fork that keeps the API of `httpx`, so its classes and their behaviour match. Because of that compatibility, an upgrade from 0.x touches only `httpx` objects that go into the SDK or come back out of it. Plain values are unaffected, and this client needs no HTTP-related change:

```python
from anthropic import Anthropic

client = Anthropic(timeout=30.0, max_retries=3)
```